# Questions and answers: where conversations go when Claude Desktop on 3P uses Microsoft Foundry

**Who operates the Claude models when Claude Desktop on 3P (third-party) is deployed with Microsoft Foundry?**
Anthropic does. Microsoft Foundry provides two hosting options for Claude models, Hosted on Azure and Hosted on Anthropic, and under each one Anthropic operates the models and handles conversation data as an independent processor for Microsoft.

**When is the hosting option selected?**
The administrator chooses it while configuring the model deployment in Microsoft Foundry.

**Does Hosted on Azure mean that inference runs in the customer's own Azure tenant?**
No. The inference service sits on Azure infrastructure, but Anthropic operates it and it is outside the customer's tenant.

**What stays on Azure infrastructure with a deployment hosted on Azure?**
Prompts and completions are processed there by Anthropic, and retained content is stored there. Content that Anthropic's safety systems have flagged for Anthropic to review counts as retained content.

**Is anything from an Azure-hosted deployment stored outside Azure?**
Yes. Operational data containing no prompts or completions is kept on Anthropic's systems outside Azure. Examples are usage and billing data, identifiers, and safety classifier scores.

**What changes with Hosted on Anthropic?**
The deployment sends prompts and completions to Anthropic's own infrastructure for inference.

**Which data terms govern this use?**
Use of Claude through Microsoft Foundry is subject to Anthropic's data use terms, for Azure-hosted and Anthropic-hosted deployments alike.